Lena, a virology technician taking AI Fluency for Scientists (beta) on Claude Academy, has a folder of files that Claude set up in her course chat but has not yet filled in. She wants them populated without writing essays or facing an endless list of questions.

Lesson 13, "Let Claude interview you" (7 minutes), supplies the wording. She attaches her "sharing rules" file from lesson 5, which holds her rules on what data to share, and sends this in the course chat:

```
Add the attached "sharing rules" file to my folder.

Then interview me so you can fill in the files you set up for me. Ask one question at a time, ten at most.

Then fill in the files and keep me updated on what you are doing.
```

The ten-question cap keeps the interview short. If she can't find the sharing rules file, she can ask Claude for help.